**`disableClaudeAiConnectors` and `disableRemoteControl`**

`disableClaudeAiConnectors` and `disableRemoteControl` are among the few Claude Code keys that are exceptions to managed settings precedence. Managed settings, which an organization deploys, normally override every other scope. For these two keys, Claude Code honors `true` from any scope even if a managed source says `false`, because `true` is the value that restricts the session. The exception for `disableRemoteControl` requires Claude Code v2.1.339 or later.

```json
{
  "disableClaudeAiConnectors": true,
  "disableRemoteControl": true
}
```